Three weeks of scientific research analysis became 35 minutes, an 800x speedup by Anthropic's description, with performance on biomedical benchmarks staying at human level. Anthropic reported this in its November 2025 article "Building AI agents for startups," along with cloning experiments validated as equivalent to 5+ year expert work. The platform, which handles experimental protocol design, literature reviews and bioinformatics analysis automatically, was developed at Stanford and is called Biomni.